Before any speed work began on a Claude-powered trivia host for bars, the client stated how much answer accuracy a faster version had to keep. A candidate now scores slightly below the baseline, outside noise, yet still clears the client's number. The engineer is unsure which test decides.

When latency is the goal of an eval hill-climb, the loop that reruns a fixed eval after each change, the rules of the latency optimization win. The quality bar that the client set there replaces the loop's usual "within noise of baseline" test, so the candidate is judged against the client's number. The two tests coincide only when no bar was given. Two other parts of the latency optimization carry over as well: the tasks it set aside and its final re-run.